When an organization's own people make API calls, take admin actions or read from the Compliance API on Claude Platform, standard Activity Feed event types cover that activity. An auditor tracing such internal actions should look at those standard types. The `anthropic_access` activities in the feed serve another purpose: they show views of covered content by Anthropic employees, and they come from Access Transparency, which excludes the organization's own activity.